The Claude Customer Support Agent quickstart runs locally after five steps. A developer first clones the anthropics/claude-quickstarts repository, then installs the dependencies, sets up the environment variables, and starts the development server. The last step is to open http://localhost:3000 in a browser. The two commands involved are run in this order, with the environment variables configured between them:

```
npm install
npm run dev
```